**Q: What do I put in a tool result when there is no result? An earlier step in the batch crashed, so this call never ran.**

Say that it wasn't executed, and mark it as an error. The Claude API needs one `tool_result` for each `tool_use` block in Claude's turn, including the calls you chose not to run. Set `is_error` to `true` and give a brief explanation in `content`:

```json
{
  "type": "tool_result",
  "tool_use_id": "toolu_02",
  "is_error": true,
  "content": "Not executed: the preceding write_file call failed."
}
```

Send it in the same user message as the other results from that turn. For your own tools, a short explanation of this kind is enough. The computer use tool and the browser use tool differ: each defines the exact text to return for skipped calls.